**Naming Claude in Chrome or the built-in browser for one task**

Claude in Chrome (the Chrome extension) and the built-in browser (part of Claude Desktop) can each be requested by name for a single task when the other is your default. For example:

*Use Claude in Chrome to summarize the report I have open.*

If the browser you named isn't available, Claude tells you and asks before switching. If you didn't name one, Claude continues with whichever browser is available.